# Anatomy of an invoice schema for Claude structured outputs

Text such as "2 widgets at $150.00 each" is easy for a person to read and awkward for a program. Structured outputs on Claude Platform close that gap: the request includes a JSON schema, Claude's response conforms to it, and code reads named fields. The two Pydantic classes below, written for the Anthropic Python SDK, show how an invoice is described.

```python
from pydantic import BaseModel


class LineItem(BaseModel):
    description: str
    quantity: float
    unit_price: float


class Invoice(BaseModel):
    invoice_number: str
    date: str
    total_amount: float
    line_items: list[LineItem]
    customer_name: str
```

**Text fields.** Four fields are typed `str`. Three belong to the invoice as a whole: `invoice_number`, `date` and `customer_name`. The fourth is the `description` on each line item. The invoice number is a string even though the sample value, 12345, is all digits, and the date 2024-01-15 is a string too.

**Numeric fields.** Three fields are typed `float`: `total_amount` on the invoice, plus `quantity` and `unit_price` on each line item. The quantity is a `float` although the sample quantities are 2 and 1.

**The repeating field.** `line_items` is a list of `LineItem` records. It lets the same request that returns the one-off values also return each billed row, such as the widgets and a $200.00 setup fee, with no second call.

**The request settings.** The extraction call is `client.messages.parse()` with `output_format=Invoice`, `model="claude-opus-5-6"` and `max_tokens=4096`.